**Briefing: terms for reviewing Claude API telemetry destinations**

An organization's telemetry destinations are the OpenTelemetry destinations that it has registered with the Claude API. To see them, send this request, which orders them newest first and can optionally return only those covering given workspaces:

```
GET /v1/organizations/telemetry_destinations
```

**Content mode.** `TelemetryDestinationContentMode` is `"metadata_only"` or `"content"`. It determines what the spans that the API exports to the destination contain.

**State.** Whether a destination receives deliveries is expressed by `TelemetryDestinationState`, which is enabled or disabled. Callers may set either one, and in some cases the API itself disables a destination that was enabled.

**State params.** In a request, `TelemetryDestinationStateParams` names the desired state by `type` alone. The `reason` of a disabled state is outside a caller's control, since the API alone sets it.

**Disabled reason.** Four values of `TelemetryDestinationDisabledReason` explain a disabled destination. The value `caller` means that a caller disabled it. The values `sustained_failure`, `invalid_address` and `redirect` are the reasons for an automatic disable by the API.

**Delivery health.** The API records the most recent delivery results at two levels. `TelemetryDestinationDeliveryHealth` covers the destination, while `TelemetryDestinationSignalDeliveryHealth` covers one signal of it. A reviewer should keep in mind that values at both levels can lag behind the latest deliveries.